**Q: A colleague told me that if our firm deploys Claude, our data ends up training the model. Is that what Anthropic says?**

No, Anthropic says the opposite. Its financial services guide to building autonomous AI agents cites a guarantee that a customer's data never trains the model. The guide pairs that guarantee with SOC 2 Type II certification and offers the two together as the reasons a financial institution can deploy AI without compromising security or intellectual property. Both points appear in the guide's discussion of building trust with explainable AI, where it argues that an institution's stakeholders need to be able to trust AI decisions.